A team lead is prototyping an inbox dashboard on the Claude Agent SDK. His current version forgets its data between sessions, needs manual refreshes and leaves no record of what changed.

The UI State and Components System in the email agent demo (anthropics/claude-agent-sdk-demos repository) shows a design that answers each complaint. State is persistent and survives across sessions. Changes propagate in real time over WebSocket, and an audit trail logs all state changes to JSONL.

His developers gain more while building: full TypeScript support with generics, templates that reload automatically when their files change, and interactive components that trigger actions from the UI. State also stays independent of presentation, so actions and listeners update data while React components display it. To try it, the team defines a state template, writes and registers a component, and adds an action.